**No `/anthropic` segment on Claude Platform on AWS**

Anyone adapting an Amazon Bedrock token-counting call for Claude Platform on AWS has to drop the `/anthropic` path prefix along with changing the host. Bedrock's path is `/anthropic/v1/messages/count_tokens`, whereas Claude Platform on AWS serves the same beta count_tokens method at `/v1/messages/count_tokens`. With the region held in the shell variable `$AWS_REGION`, the request that counts a Claude message's tokens on Claude Platform on AWS is a POST to the `aws-external-anthropic` host:

```text
https://aws-external-anthropic.$AWS_REGION.api.aws/v1/messages/count_tokens
```